Devon teaches high school chemistry and pays for Claude with his own personal account. A colleague mentioned that conversations can now be relocated into a project, and Devon wants to know which part of Claude this belongs to and whether it covers an account like his.

The Claude changelog entry "Move chats into projects," dated Dec 14, 2026 and marked Beta, carries labels that answer both questions. Its product is Claude, its feature is Projects, and its account type is Individual. The beta is therefore part of the Projects feature of the Claude product, and Anthropic lists it for individual accounts.

Devon still has to check his plan, because the entry offers the beta on Pro, Max, and Ultra plans. With an Individual account on one of those plans, he can move his own chats about lab exercises into his private projects.